Loan files, regulations and policies are among the complex documents that banks handle every day, and MVB Bank's Joel Hawks said Claude turns them into relevant summaries his bank's teams can act on. After MVB tried several AI models, Hawks judged Claude's handling of natural language "far better than the other models we tested." The reason Anthropic's case study gives for MVB selecting Claude is that Anthropic's safety approach fit the oversight a regulated bank operates under.